Someone who presses send in a Claude-based chat interface expects the reply to begin soon. The same expectation of quick initial feedback exists in other interactive applications and in real-time systems. A metric suited to these cases starts when the model receives the prompt and stops when it generates the opening token, or smallest unit, of its output. That metric is time to first token, abbreviated TTFT.